Claude Science, Anthropic's product for running scientific analyses with Claude, is in beta on five plans: Pro, Max, Ultra, Team and Enterprise. One condition applies to the two organizational plans. Users on Team and Enterprise need their admin to enable Claude Science first, before they can begin working with it.